The cold-start-interview skill of the ai-governance-legal plugin, in Anthropic's claude-for-legal repository, treats a company's prior AI impact assessment as a model of form. Claude is told to extract its structure as a template: the section headings, the depth of analysis, the format of risk statements and what mitigation looks like at that company. The result becomes the default output format for the aia-generation skill, whose name uses AIA, the abbreviation for AI impact assessment.